Zoom webhooks deliver events for every meeting in an account, so a backend has to remember which meetings it wants to follow. The REST API + Webhooks example in the partner-built Zoom plugin for Claude does this by storing each meeting's ID as a string at the moment the meeting's details are fetched:

```javascript
trackedMeetings.add(String(meeting.id));
```

The store lives only in memory, and the example's own comment says to "use Redis/DB in production". It is a plain `Set` named `trackedMeetings`, created with `new Set()` near the top of the Express server.